**Q: I'm setting up a Managed Agents agent on Amazon Bedrock with Anthropic's Terraform provider. If I set defaults for a whole MCP server and then configure one of its tools differently, the tool's own settings win, right?**

A: Yes. In the `anthropic_beta_bedrock_agent` resource, an entry in `tools.mcp_toolset.configs` can set two optional attributes: `enabled`, a Boolean for whether that MCP tool is enabled, and `permission_policy`, the permission policy for that tool. Both override the toolset's `default_config`, the default configuration for all tools from the server.

```terraform
mcp_toolset = {
  mcp_server_name = "example_server"
  default_config  = { permission_policy = { always_allow = {} } }
  configs = [{
    name              = "example_tool"
    permission_policy = { always_ask = {} }
  }]
}
```

Here `example_tool` uses `always_ask`, while the server's default is `always_allow`.